A researcher asks Claude to upgrade dependencies and rerun a long test suite, then leaves for lunch. He returns to find the session waiting on a question it asked in the first minute. He wants fewer stops, with some check still in place.

Auto mode (settings key `auto`) in the **Code** tab of Claude Desktop (Claude Code) runs without routine permission prompts. Before actions such as most shell commands and network requests execute, a background classifier checks that they match what he asked for.

He selects **Auto** in the mode selector. On the Anthropic API it is open to all users and needs Claude Opus 4.6 or later, Sonnet 4.6 or later, Haiku 5.5, or a Fable model. Organization administrators can disable it with the `disableAutoMode` key in managed settings.